# The RocketReach plugin for Claude Code and Cowork

RocketReach is a plugin in the Claude marketplace. It supplies a one-click integration of the RocketReach MCP server, where MCP stands for Model Context Protocol, and the integration is for two products: Claude Code and Cowork.

## What it is for

The marketplace listing for RocketReach describes three kinds of work. Users can find the right people and companies through what the listing calls "rich search and buyer signals." They can access verified emails, phone numbers and social profiles. They can also enrich accounts, that is, fill in further details about them.

## What it contains

Five components come with the plugin:

1. `build-list`
2. `enrich-company`
3. `enrich-person`
4. `prospect`
5. `verify-email`

## Searching by filter with `build-list`

The first of these, `build-list`, handles search by explicit criteria. It assembles a list, and the entries on that list can be either people or companies. The user narrows the list with filters. Title, seniority and department are available, as are industry, company size and location, and the listing indicates that there are more filters beyond those six. The outcome of a `build-list` search is a structured table, which the user can export.

A user who wanted people of a given seniority in one department, limited to companies of a certain size in a certain location, would combine those four filters and receive the matches in table form.